A repository that does not exist, a private repository, and a branch or commit that the repository lacks all produce the same kind of outcome when a Claude Enterprise organization checks a plugin marketplace: a report containing `valid: false`, not a rejected request. This is how `POST /v1/organizations/plugin_marketplaces/validate_repository`, the Plugins API's Validate Plugin Marketplace Repository endpoint, behaves, so a caller has to read `valid` in the report to notice these problems.